Japanese is identified as `ja`, Chinese as `zh` and German as `de` when working with Zoom Video SDK live transcription on Windows. French, Spanish and English use `fr`, `es` and `en` respectively. These six two-letter values are the ones listed under "Common Language Codes" in the Zoom plugin's Windows live transcription guide in anthropics/knowledge-work-plugins.